The front-end team behind an online furniture store writes its automation in JavaScript and dislikes piping curl into jq inside workflow files. They still need a GitHub Actions job to obtain GitHub's signed identity token so that it can draft product descriptions through the Claude API.

Workload Identity Federation (WIF) exchanges that token for a short-lived Anthropic access token, and the token can be fetched in JavaScript. The `actions/github-script` action offers the same capability as the curl approach through `core.getIDToken(audience)`:

```yaml
- name: Fetch GitHub OIDC token
  uses: actions/github-script@v8
  with:
    script: |
      const fs = require('fs');
      const token = await core.getIDToken('https://api.anthropic.com');
      fs.writeFileSync('/tmp/gha-jwt', token);
```

The argument is the audience, here `https://api.anthropic.com`. The script saves the returned JSON Web Token to `/tmp/gha-jwt`. The `id-token: write` permission is still required at the workflow or job level, since GitHub issues tokens only to jobs that request them.